**Q: How do I tell a great candidate from a merely solid one on ownership? Does the job-post-builder skill give an example?**

It does. The job-post-builder skill in Anthropic's small-business plugin illustrates its 1–5 rubric with sample anchors (descriptions of behavior at a given score) for Ownership & Accountability.

A 5 proactively identified a problem no one asked them to solve, drove it to resolution, and documented learnings for the team. A 3 followed through on assigned work reliably and flagged risks early, but didn't typically expand scope independently. A 1 waited for direction, and their examples were vague about their personal contribution versus the team's contribution.

In this example, a key difference between a 5 and a 3 is taking on unassigned work.